# Worked example: sorting a Claude plugin validation report

Mira selects **Validate** in the Claude plugin directory's developer portal, and the report for her plugin comes back with five findings, one for each possible result. She decides what each one requires.

| Finding | Result | Can she submit with it? |
| - | - | - |
| 1, marked **Blocking** | Blocks | No |
| 2, marked **Will be refused** | Refused after you submit | Yes, but the scan refuses the version |
| 3, marked **Policy hold** | Held for a reviewer | Yes, but a reviewer reads it first |
| 4 | Warning | Yes |
| 5 | Note | Yes |

Finding 1 comes first, since the plugin can't be submitted until she fixes it and validates again.

Finding 2 would let her submit, yet the scan that runs after submission would refuse the version until she either fixed the problem or won an appeal. She fixes it now.

Finding 3 is not a rejection. If she submits, an Anthropic reviewer reads the held version before it can go live. She also records that the scan may raise this same hold on every new version.

Finding 4 may stay unfixed at submission, although her plugin remains bound by the Anthropic Software Directory Policy. Finding 5 is purely informational and asks for no change.

Mira pushes fixes for findings 1 and 2, validates again, and submits with the hold, the warning and the note still in the report.